The pull-request checklist for a construction-bid drafting tool needs a line about customer tagging. The tool calls Claude on Amazon Bedrock and on Claude Models on Google Cloud (Google managed), labeling each request with the contractor it serves, and the lead developer wants reviewers to know what to verify.

The label is a user profile ID, and two rules cover it on these platforms. First, each ID must belong to a user profile the team created. Second, any request carrying an ID must come from an AWS account or Google Cloud project that is linked to the Anthropic organization that creates those profiles. Reviewers can't use a passing call as evidence, since success on these platforms doesn't confirm that the ID matches one of the team's profiles. On Bedrock the ID travels in the request body; on Google Cloud (Google managed) it travels in the `anthropic-user-profile-id` header.